An Apple app can have Claude search the web, fetch pages or execute code without running any of it locally. Anthropic's infrastructure does that work inside one round trip. These capabilities are called server tools, and the beta Claude for Foundation Models Swift package configures them per model through the `serverTools:` argument, for example `ClaudeLanguageModel(name: .sonnet5, auth: auth, serverTools: [.webSearch(maxUses: 5), .codeExecution])`.